# Pairing session: writing the claims schema for a grant parser

Two engineers are modeling the claims of a workload authorization grant, the JWT that Anthropic signs for an agent in Claude Managed Agents and sends to their authorization server. The feature is in beta and available by request.

**Priya:** My draft rejects any property that isn't in the schema.

**Tom:** Loosen that. A server should ignore claims it doesn't recognize, so an extra field shouldn't fail the grant.

**Priya:** Then which known claims can be missing?

**Tom:** The three that the customer controls. `nickname` is the agent's name, something like "Ticket triage". It might be absent, and it's truncated to 64 characters.

**Priya:** And `scope`?

**Tom:** That is the scope configured on the customer's credential. If none is configured, don't expect the claim.

**Priya:** We give each customer account an identifier such as `acme-prod`. Where does that arrive?

**Tom:** In `aud_tenant`, which is our identifier for their account, but only if their credential includes one. The parser can treat it as optional. Our policy can't: since we use `aud_tenant`, we reject a grant without it, and we check that the account belongs to the customer that `iss` identifies.

**Priya:** I typed `aud` as a list of any length.

**Tom:** Anthropic sends an array that holds one item, our server's issuer URL, exactly as our metadata has it:

```json
{
  "aud": ["https://auth.example.com"]
}
```

The audience check passes when `aud` is exactly our issuer, either as a string or as the only array item. An array with a second entry fails.